A `.plugin` file is the packaged form of a customized plugin in Anthropic's cowork-plugin-customizer skill, which requires the Cowork desktop app. The skill tells Claude to present the file with the `.plugin` extension so the user can install it directly. According to the skill, a file presented this way appears as a rich preview in which the user can look through the plugin files and accept the customization by pressing a button.